**Will I come out of AI Fluency for Scientists with anything I can keep using, or is it just concepts?**

You build three things during the Claude Academy course AI Fluency for Scientists (beta). One is a workspace where Claude already knows your research, so you can stop explaining it. Another is an agent that finds the new papers in your field and reports to you every week. The third is a benchmark made of five tasks, which shows whether a newly released model is better at your own work.